An owner updating one setting should not have to re-answer all the others. For that reason, Claude is told to open a brand update in Anthropic's Small Business plugin by checking the `## Business context` block and describing any saved Brand colors, Logo or Output preference in everyday language. A first run, which usually happens inside `smb-onboard` (the onboarding skill), has nothing saved to describe, so brand capture starts immediately. This is Step 1 of the brand-style skill.